**Q: I understand Viewer access on a Claude artifact, but how do Commenter, Contributor and Editor differ? I want teammates to update the data without touching the artifact.**

Contributor is the level for that. It lets people change the artifact's data but not the artifact itself. It exists only on Team and Enterprise plans, and only for artifacts that store shared data.

The other two levels build on each other. Commenter includes everything in Viewer, plus adding comments and downloading any files the artifact offers. Editor includes everything in Commenter, plus making changes to the artifact. Choose Commenter for feedback and Editor for people who should rework the artifact.